The team behind a greenhouse climate-control product already operates a Kubernetes cluster and would like its agent backend to run there too, without learning a second interface. Self-hosted Claude Managed Agents fits that wish: you run the server yourself, and it exposes the same API as Anthropic's hosted Managed Agents service. Code talks to it through the official SDK, cURL or the `ant` CLI, with the server's address as the base URL and a server API key in place of a Claude API key.

Access has to be granted. The team's route is to contact its Anthropic account team and request it. If a Claude Console organization they belong to already has access, they sign in to the Claude Console at https://platform.claude.com and switch to that organization.